**Music Generator in the Claude marketplace: an overview**

Music Generator is a plugin listed in the Claude marketplace, at claude.com/marketplace/plugins/music-generator, where it carries an "Add to Claude" button. Its listing describes it as a chord arranger. The input is a set of explicit MIDI notes, meaning notes that the user spells out. The output is an instrumental audio file in which those notes are rendered with the chosen instrument, and that file is saved in the user's MegaScenes library.

The name could suggest a tool that composes from a written description, but the listing rules that reading out: "It arranges the notes you supply, without a text-to-music model." A text-to-music model is one that produces music from a verbal prompt. Music Generator does not use one, so the musical material comes from the user.

Two components are included in the plugin:

1. **Music Generator Megascenes** is the component that connects to megascenes.com.
2. **midi-arrangement-megascenes** describes when the plugin applies and what Claude should do. It is intended for the case in which a person wants an instrumental arrangement of MIDI notes that they have supplied. In that case it directs Claude to create the finished file with MegaScenes and then hand the person the link to that file.

The two parts cover different sides of one job. The first supplies the connection to megascenes.com, and the second supplies the instruction that ends with a file link in the person's hands.